A hobbyist writing an astronomy observation planner works in three places: her laptop, a remote machine with no browser, and an automated build pipeline. She wants each to reach the Claude API.

On the laptop, the `ant` CLI's interactive sign-in fits. It opens a browser-based OAuth flow against the Claude Console. On the remote machine, the same command takes a flag:

```bash
ant auth login

# No local browser:
ant auth login --no-browser
```

With `--no-browser`, the CLI prints the authorize URL. She opens it where she has a browser, then pastes the returned code into the terminal.

The pipeline is a different case. Interactive sign-in is intended for local development and scripting on your own machine. Non-interactive workloads such as CI, servers, and containers should use Workload Identity Federation instead.